**Q: We're about to set up our first mixed team of people and agents. Is there a short checklist for whether we're ready?**

Anthropic's article "Building effective human-agent teams" offers five questions for teams laying the foundation:

1. Is all the information and access that agents and humans need both public and broadly searchable?
2. Can the roster of humans and agents, and what each member owns, be written down?
3. Does every human and agent have access to the right tools for their job?
4. Are there rubrics or tests for verifying key work products?
5. Does the team have a clear north star, meaning an ambitious, wide-reaching goal, that everyone can reference?